Pro and Max subscribers in the US are the people eligible for the waitlist of Anthropic's research-preview agent, the one that takes work by message and keeps going while the user is away. Customers on Team or Enterprise plans are not yet covered. The product with these access conditions is Claude Duet.